**Q: I've run a lot of cross-functional projects and I prefer one task per line with one accountable owner. Am I right that the employment-legal expansion tracker is built that way?**

Yes. The international-expansion skill in the employment-legal plugin (Anthropic's claude-for-legal repository) tells Claude to generate one open item per action identified across Steps 2-4 of its workflow. Its instruction reads: "Do not collapse multiple actions into one item — each item should be completable and attributable to a single owner."

So a tax counsel action and a Finance / Payroll action belong in separate entries of the YAML tracker, each with its own `owner` and `status`. The outside-counsel briefing request from Step 4 is added as a single open item, owned by Outside Counsel, with the full briefing agenda placed in its `questions` field.